The delete-group operation of the Admin API (`DELETE /v1/organizations/rbac_groups/{rbac_group_id}`, scope `write:rbac_groups`) removes a Claude Enterprise group, and its former members feel two changes. Their access shrinks, because the permissions granted by the roles attached to the group no longer reach them. Their spending controls change as well: if the group had a spend limit, it stops applying to them. Organization membership is untouched, so nobody leaves their organization. Groups with `source_type: "scim"` cannot be deleted this way and return 400.